**Q: My environment for Claude Managed Agents is ready and I have its ID. That's all `sessions.create` needs, right? I assumed the agent gets made behind the scenes.**

It doesn't. A session needs an agent that already exists, so an environment ID alone isn't enough. The agent is the reusable object that holds the model, system prompt and tools, and you create it yourself with `agents.create()`. In the Python SDK that means `client.beta.agents.create` comes first and `client.beta.sessions.create` comes second, pointing at the agent you got back:

```python
agent = client.beta.agents.create(
    name="Coding Assistant",
    model="claude-opus-5-6",
    tools=[
        {
            "type": "agent_toolset_20260401",
            "default_config": {"enabled": True, "permission_policy": {"type": "auto"}},
            "configs": [
                {"name": "web_fetch", "enabled": False},
                {"name": "web_search", "enabled": False},
            ],
        },
    ],
)

session = client.beta.sessions.create(
    agent=agent.id,
    environment_id=environment.id,
    async_tools={"type": "enabled"},
)
```

Agents persist, so the first call happens once and its ID serves every later session.